**What's the proof that Claude Code actually loaded my mod? And can I see which events it picked up?**

One debug log line answers both questions. Start Claude Code with `--debug` or `--debug-file <path>` and search the log for your mod's name. A mod that loaded has a line that names it and lists the events it handles:

```text
hooks module first-mod@inline loaded (worker, environment 2, tier user); events: session.start,tool.call,command.run,ui.render
```

In this example the mod `first-mod` loaded and handles four events: `session.start`, `tool.call`, `command.run` and `ui.render`. The log also has a line for every module Claude Code refuses, so check for that if you don't find the `loaded` line.